**How details carry over between Claude conversations**

Facts about a person's team, the projects they are working on and their preferred working style can follow them from one Claude conversation to the next. The record builds up during normal use, and it stays open to the person, who may review or change it whenever they like. This feature is Memory, and anyone who finds it is not yet active can enable it in Settings.